**How to Write an Evaluation File for an MCP Server**

These steps follow the MCP Server Evaluation Guide in the mcp-builder skill of Anthropic's anthropics/skills repository. An evaluation here is a set of questions that an LLM answers using only an MCP server's tools.

**Step 1: Keep each question separate.** No question should depend on the answer to another, and none should assume that processing another question has already performed write operations. A question also should not instruct or require modifying state to reach the correct answer.

**Step 2: Choose subjects that hold still.** The answer must not change, so avoid anything that relies on dynamic "current state". The guide names three things not to count: reactions to a post, replies to a thread and members in a channel.

**Step 3: Reduce the answer to one value.** Answers are verified by direct string comparison. Suitable values include a user ID or name, a channel ID or name, a URL, a title, a numerical quantity, a timestamp, a boolean, an email address, a file name or a multiple-choice answer. The answer must not require special formatting or complex, structured output.

**Step 4: State the format when several are possible.** If the answer could be written in many ways, the question itself must say which to use, as in "Use YYYY/MM/DD."

**Step 5: Write the XML.** The root element is `<evaluation>`. Inside it, each `<qa_pair>` holds one `<question>` and one `<answer>`:

```xml
<evaluation>
   <qa_pair>
      <question>Your question here</question>
      <answer>Single verifiable answer</answer>
   </qa_pair>
</evaluation>
```